**What belongs in a `tool_result` block?**

*I'm writing my first weather tool for the Claude API. Should the response be only the forecast, or can I tack on notes like "answer in two sentences"?*

Only the forecast. A `tool_result`, the block in which your application hands a tool's output back to Claude, should hold just the data. A note such as "answer in two sentences" is an instruction from you, and Claude is trained to view instructions inside tool results as potentially untrusted third-party content. Mixing the two can lead Claude to refuse to act on the result or to ask the user for confirmation. Your formatting note can go in a `user` turn after the `tool_result` block. On supported models, a mid-conversation system message also works for it.